**Q: I've gathered our last ten PRDs for the product-legal setup interview. That's what it wants to read, correct?**

No. The cold-start-interview skill of the product-legal plugin (Anthropic's anthropics/claude-for-legal repository on GitHub) asks for ten of your past launch reviews, meaning the reviews you wrote, and explicitly not the PRDs (product requirements documents). Its wording is "Not the PRDs — *your* reviews. That's where your calibration lives." Calibration here means your company's pattern of what gets blocked and what ships. Before the reading, the skill has Claude ask about your company, your review process and what you have blocked before. Pull together ten launch review documents for the seed set instead.